**I lowered `API_TIMEOUT_MS` so Claude Code would give up on stuck requests faster through our Claude apps gateway. Now turns die with `Request timed out`. Shouldn't the retries save them?**

Retries can't help when the timeout is shorter than the gateway's normal response time. `API_TIMEOUT_MS` has to stay above the time the Claude apps gateway takes to send the first bytes of a streaming response. Any request that waits longer than your value times out, and each retry that waits just as long times out the same way, so the turn can end with `Request timed out`. Lowering the value to retry an unanswered request sooner is still possible, provided the new number clears the gateway's time to first byte.